During a design review, a platform architect asks why her team's Model Context Protocol (MCP) client must now expect any JSON from a tool. All the team ever wanted was to receive lists, and a narrower fix seems easier.

SEP-2106, the MCP proposal created on 2026-01-06 and now Final, addressed that option. Merely extending `structuredContent`, a tool result's structured data, to allow arrays would have been incomplete. The root cause was that the schema types were artificially restricted to `type: "object"`.

Allowing any valid JSON Schema did three things. It enabled the full power of JSON Schema 2020-12, it matched the specification's own claim of JSON Schema support, and it gave one consistent approach in place of piecemeal fixes. Her client should therefore handle whatever a tool's `outputSchema` describes, whether arrays, primitives or compositions. A tool's `inputSchema` still requires `type: "object"`.